To grade entities that Claude extracted, treat predictions and hand-labeled gold names as Python sets and count their intersection as true positives. Precision divides that count by the predicted set's size, recall divides it by the gold set's size, and an empty denominator yields 0.0. Names are first lowercased, stripped and mapped through an alias dictionary, `ALIASES`, so variants match. The Claude Cookbook knowledge graph guide calls these steps `prf` and `norm`.

```python
def prf(predicted, gold):
    tp = len(predicted & gold)
    p = tp / len(predicted) if predicted else 0.0
    r = tp / len(gold) if gold else 0.0
    f1 = 2 * p * r / (p + r) if (p + r) else 0.0
    return p, r, f1

def norm(name):
    lower = name.lower().strip()
    return ALIASES.get(lower, lower)
```